Promptfoo is the tool used by the evaluation scripts of the "Retrieval Augmented Generation with Claude" guide in Anthropic's anthropics/claude-cookbooks GitHub repository. Those scripts are stored in the `evaluation/` directory of the guide's folder, `capabilities/retrieval_augmented_generation/`. The guide's README does not give the evaluation steps itself and points readers to a separate file in that directory:

```
evaluation/README.md
```